`OTEL_RESOURCE_INCLUDE_HOST`, which adds `host.name` and `host.id` to Claude Code's OpenTelemetry data on v2.1.326 or later, stays off if a managed or user settings file sets it to `0`. A `1` in your shell or in a lower-precedence file doesn't override that `0`. Change the `0` itself, or ask your administrator if it lives in managed settings. Claude Code reads the variable once at startup, so start a new session after any change.